# Decision guide: waiting, caching and telemetry for unattended Claude Code jobs

A platform that runs Claude Code jobs in non-interactive mode (`claude -p`) has three choices to settle.

**How long should a job wait for background work?** Subagents and workflows can still be running after the final turn. `CLAUDE_CODE_PRINT_BG_WAIT_CEILING_MS`, supported from v2.1.182, is the ceiling on that idle wait in milliseconds.

- Leave it unset to get `600000`, which is 10 minutes.
- Raise it when results arrive further apart than that. The idle wait restarts whenever Claude takes a turn to handle a background result.
- Use `0` to wait indefinitely.

**Which control should set the prompt cache TTL?** The TTL is the cache's time to live.

- To choose `5m` or `1h` for the main conversation, use `CLAUDE_CODE_PROMPT_CACHE_TTL` (v2.1.242 or later). It beats both the `promptCacheTtl` setting and `ENABLE_PROMPT_CACHING_1H`. The API charges a higher rate for 1-hour cache writes.
- If `FORCE_PROMPT_CACHING_5M` is in effect, expect it to override `CLAUDE_CODE_PROMPT_CACHE_TTL`. Look for it when a requested `1h` doesn't take hold.

**What decides telemetry on a third-party provider?** The answer depends on `CLAUDE_CODE_PROVIDER_MANAGED_BY_HOST`, which host platforms set when they embed Claude Code and manage model provider routing for it.

- Without that variable, Claude Code applies an automatic telemetry opt-out on providers such as Microsoft Foundry, Google Cloud's Agent Platform, Claude Platform on AWS and Amazon Bedrock.
- With it, the automatic opt-out is skipped. Telemetry then follows the standard `DISABLE_TELEMETRY` opt-out, so a host that wants telemetry off on those providers relies on that variable.